A technical program manager is scoping an AI assistant and needs to separate what the model supplies from what her own engineers must build. Vapi's Composer, an agent that builds and configures voice agents through conversation, shows one such division. Claude provides the intelligence layer in Composer, selecting and invoking tools from a suite that mirrors the full Vapi API. Vapi's team built everything else. That work included the architecture, which is modular and has a runtime router, a shared chat kernel and a pluggable UI shell. It also included the observability and the fallback logic between the direct Anthropic API and Amazon Bedrock. A team of five Vapi engineers took Composer from prototype to general availability in 2.5 months.